An insurance-claims startup runs its Claude workloads on Amazon Bedrock. A developer there is building an intake agent that delegates damage-report summaries to a helper, and has copied a team configuration from a colleague's non-Bedrock project, including a second model the agent consults mid-turn.

That configuration needs changing. On Amazon Bedrock, the `multiagent` field of a Claude Managed Agents agent takes only the `coordinator` type. The `multiagent_20261001` type can't be used there, and advisor models, the mid-turn consultants, are not available. The block has to look like this Python dictionary, where `summarizer` is the stored helper agent:

```python
multiagent = {"type": "coordinator", "agents": [summarizer.id]}
```

A `coordinator` agent delegates only to the agents it lists and can't start workflow runs, the background programs that run many agents in phases. The intake agent should be designed around its listed helper, with the advisor dropped.